Calling a Claude Compliance API endpoint that a key isn't scoped for produces a message that spells out both sides of the mismatch:

```
Missing required scopes. Got: [<scopes the key carries>] Needed one of: [<scopes the endpoint accepts>]
```

On the delete endpoints the second part reads `Needed: [...]`. A key with `Got: ['read:compliance_activities']` that hits an endpoint answering `Needed one of: ['read:compliance_user_data', 'read:org_audit']` holds neither of the accepted scopes. The text doubles as a way to inspect an existing key's scopes, and it arrives with HTTP status 403 and the type `permission_error`.